Nomvula moderates a developer community and is curious whether the Model Context Protocol (MCP) project plans to learn from patterns in conduct reports when it rewrites its rules, instead of relying on guesswork.

The MCP Governance Working Group, which drafts and maintains the Code of Conduct text, has this as a stretch goal in its charter. The goal is to receive an aggregated, anonymised Code of Conduct trend report from the formalised Code of Conduct handling body, and for that report to inform policy revision. Nomvula should read it as an aspiration: the stretch goal is tracked, but it is not required for the group to count as successful. The report would come from a separate body because handling individual incidents is out of scope for the Governance Working Group, and formalising the reporting and handling path is itself a work item still in Planning.